A board meeting is tomorrow, and the CEO of a hotel review-response tool wants to see which hotel groups are active without asking an engineer to write a query.

The Claude Console shows this for apps using Claude Platform OAuth linked billing (beta). Each customer has a user profile, the record the app owner created to link it. The User profiles page, at https://platform.claude.com/customers/user-profiles, lists every profile's **Requests**, **Tokens** and **Your spend** over the last 28 days. Clicking a hotel group's profile opens its usage over the last 7, 28 or 90 days, so the 90-day view covers a longer trend.

The OAuth app's **Overview** tab also lists that app's linked customers. The User profiles figures refresh about once an hour, and a request can take a few hours to appear.